**Does Claude for Government single sign-on work with SAML?**

*Our identity provider is set up for SAML. I'd heard Claude for Government was OIDC only. Do we have to switch?*

There is no need to switch, because the Single sign-on step of the Claude for Government setup wizard supports both OIDC and SAML. That step displays values meant for your identity provider. Create an application in the provider and paste in the values that apply to it. Since your provider uses SAML, you then take its metadata XML and paste it on the **SAML** tab of the step. An agency using OIDC would instead enter its provider's details and select **Connect**.